On his laptop, a developer at a news aggregator let his Python research agent search the web and open local files. He is now moving it to a shared server and plans to copy the tool list over unchanged, since it has always worked.

The Claude Cookbook guide "Hosting your agent" (May 22, 2026) makes one deliberate change at this step. Its Claude Agent SDK research agent originally has `WebSearch` and `Read`, and the hosted server narrows the list to `WebSearch` only. The server has no upload path, so the only files `Read` could reach are other sessions' transcripts, meaning other saved conversations, and the container's own environment. A prompt-injected web result, which is a page carrying planted instructions, could walk the agent into leaking them. If his server likewise accepts no uploads, the same reasoning tells him to remove `Read` and keep `WebSearch`.